Developers who want to build an application on Cloudflare, test it and then deploy it there can look to the Claude plugin marketplace on claude.com. One entry covers all three of those stages, and it does so by pairing the Cloudflare MCP server with platform guidance Skills. That entry is the plugin named Cloudflare.